For a camping gear rental site, a developer is assembling packing-list prompts to send to Claude in one go from PHP. The first attempt flattens everything into one level, with a label, the model and the messages side by side in the same array.

A request in the Claude PHP SDK's Message Batches API has two parts instead. One is an ID that the caller chooses, placed under `customID`, such as `'req-1'`. The other is a `params` array, which holds the model, the token limit and the messages:

```php
$request = [
    'customID' => 'req-1',
    'params' => ['model' => 'claude-opus-5-6', 'maxTokens' => 1024, 'messages' => [...]],
];
$batch = $client->messages->batches->create(requests: [$request]);
```

A meaningful ID, such as a trip type, pays off later, because results arrive in any order and are matched on `$entry->customID`. The key may also be written `custom_id`, but `customId` leaves the request with no `custom_id`.